**Retiring a home-made container runner**

To grade fantasy-football trades, a developer has Claude write small statistics scripts, and he runs them in containers he starts and tears down himself. With a Messages API agent loop, provisioning that sandbox (an environment for running agent-generated code) is his responsibility.

Under Claude Managed Agents, a beta feature using header `managed-agents-2026-04-01`, the session sandbox handles code execution, file operations and bash. In the Python SDK he gives the agent the built-in toolset:

```python
agent = client.beta.agents.create(
    name="Trade Grader",
    model="claude-opus-5-6",
    tools=[{"type": "agent_toolset_20260401"}],
)
```

Once he creates a session from this agent and an `environment_id`, built-in tools run inside the sandbox automatically, so his container runner is no longer needed for Claude's scripts. On Amazon Bedrock, parts of the standard migration guidance don't apply as written.